`ant` CLI 1.32.0, Python SDK 1.5.0, TypeScript SDK 0.125.0 and Go SDK 1.72.0 are the minimum versions at which a Claude Managed Agents self-hosted worker runs on the per-session secret alone. From these releases onward, a container needs `ANTHROPIC_WORK_SECRET` (the work item's `work.secret`) and no environment key. Should the worker's error ask for the environment key, check the installed version and the secret. Do not respond by adding `ANTHROPIC_ENVIRONMENT_KEY`, since it opens every session in the environment.